Attribute Mappings is the area of the PingOne SAML application for Claude where the email attribute is connected to its source. There, an admin maps `email` to the PingOne Email Address attribute. This mapping belongs to the SAML configuration step of PingOne single sign-on setup for Claude Team plans, Enterprise plans, and Console organizations.